**"command not found" from the Claude icon in a JetBrains IDE**

"command not found" can appear when you click the Claude icon added by the Claude Code JetBrains plugin. Start by verifying in a terminal that Claude Code is installed:

```bash
claude --version
```

Next, configure the Claude command path in the plugin settings under **Settings → Tools → Claude Code [Beta]**. WSL users should enter the WSL command format there, replacing `Ubuntu` with their own distribution name:

```text
wsl -d Ubuntu -- bash -lic "claude"
```